**I enabled `aws` on the `anthropic` crate to call Claude through Amazon Bedrock. That's the right switch, isn't it?**

No, Bedrock has its own. The Anthropic Rust SDK (beta) splits AWS access across two Cargo features. The `aws` feature gives you the client for Claude Platform on AWS. The Amazon Bedrock clients come from the `bedrock` feature, which covers both `bedrock-mantle` and `bedrock-runtime`:

```bash
cargo add anthropic --features bedrock
```

After that, import the matching module from `anthropic::platforms`:

| Platform | Feature | Module |
| --- | --- | --- |
| Amazon Bedrock (`bedrock-mantle`) | `bedrock` | `bedrock_mantle` |
| Amazon Bedrock (`bedrock-runtime`) | `bedrock` | `bedrock` |
| Claude Platform on AWS | `aws` | `aws` |

Keep `aws` only if you also use Claude Platform on AWS.